**Q: If a Claude Code feature is "Covered" under our BAA, does that settle whether we should let people use it? I'm thinking of bypass permissions mode.**

It doesn't settle that. In a Claude Enterprise organization with the HIPAA configuration applied, "Covered" means only that your Business Associate Agreement (BAA) with Anthropic applies to the Claude Code or Cowork feature, so members can use it to process protected health information (PHI). The label answers a contractual question and nothing more.

Whether to allow a feature remains your organization's decision. Bypass permissions mode, one of the modes that let Claude act with fewer approvals from the member, is an example of a feature where that choice is yours to make.